**Files belong to the API key or conversation that uploaded them, right? So another request of ours couldn't read them?**

That's a mistaken assumption. In Claude's Files API, a file is scoped to the workspace it was uploaded in, not to an end user, conversation or session. Any request in that workspace can reference it, and any API key with access to the workspace can access it.

The practical consequence is that your application must never accept file IDs from untrusted sources. If someone outside your control can supply a `file_id` that your code places in a Messages request, they can point it at any file in the workspace. For files that must stay separate, put them in their own workspace and access them only with keys scoped to that workspace.